**I've got Claude Code open in a repo with old Claude model references in a dozen places. What do I type to move it to the newest Opus?**

Enter this command in Claude Code:

```text
/claude-api migrate this project to the latest Claude Opus model
```

Claude Code then migrates the project's code to the newer model. If the project calls Claude Models on Google Cloud (Google managed), review the endpoint setting as well. Regional endpoints such as `"us-east5"` serve only Claude Sonnet 4.6 and earlier models, so newer models need `"global"`, `"us"` or `"eu"`. Calls to Claude Opus 5.6 on that offering also require data sharing turned on or zero data retention approved for the model, or they return a 403 error.